**Has cleaning up a bloated agent prompt ever failed to save money?**

*Looking for a real counterexample before I budget a prompt cleanup for our Claude agent.*

Yes, there is a measured one from an eval-driven cost-reduction search. The prompt's opening text was dated and full of ritual that tends to inflate turns: forced plan files, re-reading after every edit, and running the full test suite after every change. On audit it looked like a clear saving, and the point prediction for the cleaned version was a cost cut of about 32%. The cleaned opener saved nothing. Two cleanup configurations were tested, each with an 80% cost interval registered before the run, and both landed above the ceilings of those intervals. Treat your own expected saving as a prediction to test on your eval.